**`message_delta` and `message_stop` in a relayed Claude Code stream**

`message_delta` and `message_stop` are the final events of a streaming inference response, and Claude Code expects an LLM gateway to relay the full event sequence, in order, all the way through them. If the response body ends cleanly after a content block has started but before the final `message_delta`, Claude Code treats the response as a dropped connection. A clean end to the body does not count as completion in that situation.